Namespaces beginning with `Anthropic.Models.Beta` end in the name of the resource whose types they hold. For Claude Managed Agents (beta) in C#, `Anthropic.Models.Beta.Environments` serves environment creation, `Anthropic.Models.Beta.Agents` serves agent creation, `Anthropic.Models.Beta.Sessions` serves starting sessions, and `Anthropic.Models.Beta.Vaults` holds the types for `client.Beta.Vaults`. An unfamiliar type name should be looked up in the SDK repository and never guessed.

```csharp
using Anthropic.Models.Beta.Agents;
using Anthropic.Models.Beta.Environments;
using Anthropic.Models.Beta.Sessions;
```